`aws-external-anthropic:ListComplianceActivities` is the IAM action that your principal needs in order to read the Compliance API Activity Feed on Claude Platform on AWS. That feed is where Access Transparency delivers `anthropic_access` events when someone at Anthropic views your data. On this platform you sign each request with your AWS credentials instead of using a Compliance API key.